"Get started with Claude Managed Agents" is the quickstart for the Claude Managed Agents beta, and it runs on a cloud environment. That environment type is the default: Anthropic runs an isolated container for each session, with common languages and tools installed, so you host nothing. Newcomers, and anyone undecided about where tools should run, are advised to begin there too. The other option, a self-hosted sandbox on your own infrastructure, should be picked only if tools must run on infrastructure you control.